When a user clicks an app's Claude sign-in button, their browser has to reach the page where they log in to Claude and approve the app. In Sign in with Claude (Claude Platform, beta), the back end sends them there by replying with an HTTP 302. A Python back end builds the target like this, where `query` is the URL-encoded string of authorization parameters:

```python
AUTH = "https://auth.claude.com"
authorize_url = f"{AUTH}/oauth/authorize?{query}"
```

The resulting address is the authorization endpoint, `https://auth.claude.com/oauth/authorize`.